An organization that wants daily activity data for each connector finds it in the Claude platform's organization Analytics API, where a given day's per-connector data is represented by `AnalyticsConnectorActivity`. Connector activity can also be grouped along a chosen dimension, and three are available:

- `"product"`
- `"rbac_group_id"`
- `"user_id"`

These values belong to the type named `AnalyticsConnectorGroupBy`.